**Old recovery steps can be superseded once resumption is on**

An application may already handle a given stop by following the steps of some other Claude Platform feature. After its requests enable token-based resumption, that handling may no longer be the right one. Where both features address the same stop, the other feature's steps are replaced, and the developer follows the troubleshooting fixes for Resumable Messages, a beta feature, instead.